**GKE 1.36 as the target of the first migration step**

GKE 1.36.3-gke.1767000, or a later 1.36 version, is the upgrade target in step 1 of the self-hosted Claude Managed Agents move to Agent Sandbox `v1beta1`. These versions serve `v1alpha1` and `v1beta1` together. Only clusters earlier than 1.36.3-gke.1767000 need the upgrade.

Warning: GKE can't return to 1.35, and rolling back to release 0.16.0 or earlier needs 1.35.